**Q: What columns are in the alts-brief position table?**

Step 3 of the alts-brief skill, in Anthropic's Claude for Financial Advisors plugin, builds one row per position with nine columns:

```
| Fund | Manager/Strategy | Commitment | Called-to-Date | NAV | Unfunded | Recent Activity | Lockup/Liquidity | As-of Date |
```

Recent Activity lists the fund's capital calls and distributions from the lookback window. After them comes any upcoming call for that fund, marked upcoming with its amount and due date. The upcoming call belongs in the row because the flags in Step 4 cite these rows, and a call mentioned only elsewhere would leave the cash flag with no row to point at.